**Worked example: reading effective settings for a Claude Enterprise organization**

An administrator of a Claude Enterprise organization calls the Claude Compliance API with an API key that was not created in that organization:

```
GET /v1/compliance/organizations/{organization_id}/settings
```

The reply is a `SettingRetrieveResponse` object, and the administrator reads it in four steps.

First comes the question of what the values mean. They are the resolved settings in force for this one organization at read time, and they show the enforced state. Each setting is listed once at most, in a fixed relative order. Any limit that stems from a member's role is not reflected.

Second, the administrator looks for the settings that report a compliance arrangement with Anthropic. For a Claude Enterprise organization, the response reports Claude Code zero data retention, customer-managed encryption keys (CMEK) and US-only inference. It also reports the HIPAA configuration for Claude Code and Cowork and the unified HIPAA configuration, whose name is `hipaa_full_configuration_enabled`.

Third, the administrator considers scope. Those arrangement settings state whether each arrangement is in place for the organization as a whole. If one workspace carries its own retention setting, this response does not show it.

Finally, the administrator notices that `smart_reports_attribution_enabled` is not in the list. Recording the setting as off would be a mistake. The Compliance API can omit it when the API key was not created in the requested organization, which is the case in this call, so its absence does not indicate that it is off.